Priya maintains developer tooling at a logistics company and wants to read the code behind some features that arrive with Claude Code, such as the pane of uncommitted changes and the charts in the transcript. She finds it in the `mods/` folder of the anthropics/claude-code repository.

A mod is a Claude Code plugin whose behaviour lives in a hooks module. That module has one entry, `register(on, options)`, which hooks the engine's events as functions with the shape `($, e, next)`. Seven mods ship inside Claude Code: `sec-default`, `diff`, `telemetry`, `agents-md`, `privacy`, `hipaa-default` and `easel`. The folder holds their source code, published as it is built into the binary. Priya opens `mods/diff` for the changes pane and `mods/easel` for the charts, and in each she starts reading at the `register` entry.